An architect has asked Claude, through the Framer plugin, to rework the portfolio page of her firm's website. The first result is close, but the spacing between projects feels off, and she is unsure whether she must finish it in chat or whether the changes go live without her say.

The Framer plugin gives her a choice at both points. For refinement, she can keep iterating with her agent in the chat, or open Framer to review and refine the result in the visual editor. For publishing, the plugin's listing says it happens "When you're ready": she can publish the changes herself, or ask the agent to publish them for her. She might adjust the spacing by hand in the visual editor and then ask the agent to publish.